`vault_credential` is the event type prefix that the Claude API's beta webhooks use for changes to vault credentials, the credentials that a vault owns. Four types share the prefix, and each has its own data object:

- `vault_credential.created`: `BetaWebhookVaultCredentialCreatedEventData`
- `vault_credential.archived`: `BetaWebhookVaultCredentialArchivedEventData`
- `vault_credential.deleted`: `BetaWebhookVaultCredentialDeletedEventData`
- `vault_credential.refresh_failed`: `BetaWebhookVaultCredentialRefreshFailedEventData`

The type string arrives in `data.type` of the `BetaWebhookEvent` payload, whose own top-level `type` is always `event`.